**Turning competitor changelogs into a backlog discussion**

Recent competitor releases and long-running positioning are different topics, and a team benefits from discussing them apart. To get a list of rival releases that still await a response, one that can feed a conversation about the backlog, add a specific request when prompting Claude Cowork for a competitive teardown: ask for "everything they shipped last quarter that we haven't answered."